**Q: PromQL for total Claude Code spend, and spend per model?**

Both come from `claude_code_cost_usage_USD_total`, the name the Claude Code cost metric has in Prometheus. Kashyap Coimbatore Murali's Claude Code ROI guide (anthropics/claude-code-monitoring-guide) gives these queries with sample results:

```promql
# Total cost across all sessions
sum(claude_code_cost_usage_USD_total)
{} 0.43

# Cost by model type
sum(claude_code_cost_usage_USD_total) by (model)
{model="claude-opus-4-20250514"} 0.429
{model="claude-3-5-haiku-20241022"} 0.0006
```

The plain `sum` returns one dollar figure covering all sessions. Adding `by (model)` produces one line for each model. In the guide's example data, almost all of the $0.43 total came from `claude-opus-4-20250514`, with `claude-3-5-haiku-20241022` contributing $0.0006. The queries return data once Claude Code metrics are flowing into Prometheus.